**How much did security matter when AES picked Claude on Google Cloud?**

Anthropic's case study calls it paramount. AES, an energy company automating its internal safety audits, had sensitive data to protect, and running Claude on Google Cloud gave it the enterprise-grade security it needed. The arrangement also eased approval. Dr. Marwan Sherri, Data Scientist at AES, said: "Integrating Google Cloud with Claude made it easier to get approval to start API calls. Because it's already integrated and all security issues are addressed." In his account, the existing integration is what smoothed the path to getting permission to call the model.